`write:ip_allowlist` is the scope that lets a Claude Enterprise Admin API key read and replace the organization's IP allowlist through the beta Admin API endpoints. A key with this scope keeps working after the person who created it changes role or leaves. Any credential that can replace the list is powerful in two directions. It can widen the list until every IPv4 address is admitted, or it can block every system that the allowlist covers apart from its own. In a Claude Console organization, the blocked systems can include production API traffic.